**Spotting overly repetitive plugin content ahead of a scan**

A large log or data file can make a plugin too repetitive for the content scan in Claude Enterprise. Marketplace validation in the Plugins API runs no scan itself, yet it estimates this condition and attaches the warning `marketplace_sync_plugin_not_scannable` to the affected plugin. Organizations with scanning turned off see that warning as well. Because it is only an estimate, a report without it does not rule out trouble: the real scan may still finish as `errored`.